**Labeling PNG and JPEG files sent to Claude**

A .jpg file and a .jpeg file receive the same label when they are sent to Claude as base64: `"image/jpeg"`. A .png file is labeled `"image/png"`. The Claude Cookbook transcription recipe (Anthropic Python SDK) follows this pattern, using `"image/jpeg"` for `vehicle_form.jpg` and `org_chart.jpeg` and `"image/png"` for `school_notes.png`.

```python
{
    "type": "image",
    "source": {"type": "base64", "media_type": "image/jpeg", "data": base64_string},
}
```

The label goes in the `media_type` field of the image block's `source`, next to `data`, which holds the encoded file.